Olu operates a hosted triage agent that wakes only when an HTTP request reaches it. It needs to react to incidents from a remote MCP server, but holding a connection open for days isn't practical on his platform.

Webhook delivery in the MCP Events extension was designed for remote servers where a long-lived connection is impractical. Under SEP-3415 (created 2026-10-05, for protocol revision `2026-07-28` and later), the client calls `events/subscribe` to register an `https` callback URL, and the server POSTs signed events to that URL as they occur.

Olu first checks in `events/list` that the event type, such as `incident.created`, includes `"webhook"` in its `delivery` list. The subscription carries a TTL, so unless the server grants no expiry, his client calls `events/subscribe` again before it runs out.